One developer at a small animation-software company edits everything herself: the private login server's metadata and the render-queue MCP server's `/.well-known/oauth-protected-resource` document. She would like to repair sign-in from Claude Enterprise in those documents.

The MCP tunnel method for this is **split metadata**: the documents list one hostname for browsers and a tunnel hostname, which accepts connections only from Claude, for Claude's calls. It is the choice only when no case for the other method, Tunnel OAuth configuration, applies. She confirms that no client on her network reads either document to sign in, that she can edit both, that tunnel hostnames in them are acceptable, and that her server doesn't add its own issuer to the redirect after sign-in, as Keycloak does.

The trade-off is that the `issuer` changes for each application that validates it, and connected members might need to connect again.